**Q: Can I save a prompt in Claude Code and call it by a short name? Where would the file go?**

Yes. Claude Code calls this a skill: a reusable prompt that you run as a slash command. Put a file named `SKILL.md` in a folder named for the skill under `.claude/skills/`:

```
.claude/skills/<name>/SKILL.md
```

You then run it by typing `/name`, where `name` matches the folder. For example, a skill stored at `.claude/skills/standup/SKILL.md` runs when you type `/standup`. This suits any prompt you keep retyping, such as asking Claude to summarize today's work from `git log` and format it for standup.